Your organization's claude.ai retention policy sets how long chat, file and project content remains retrievable through the Compliance API. The organization controls this policy, and a user can remove content earlier by deleting it. Once retention has removed an item, the Compliance API can't return it. Where the policy is shorter than your eDiscovery horizon, export chat and file content while the retention window is still open.